**Q: Where does `/create-docker-mcp-tunnel` keep credentials, and could I commit them to git by accident?**

The mcp-tunnels plugin's command creates `config` and `data` subdirectories in the deployment directory (`$DIR`) and stores the Anthropic MCP tunnel's `TUNNEL_DOMAIN` and `TUNNEL_TOKEN` in `$DIR/.env`. Docker Compose auto-loads that file, and it survives reboots, unlike a shell `export`.

Two commands then restrict the file's permissions and keep it from being committed:

```bash
chmod 600 "$DIR/.env"
printf '.env\ndata/\n' > "$DIR/.gitignore"
```

The `.gitignore` excludes both `.env` and `data/`. That second entry matters because the sensitive private keys `data/tls.key` and `data/ca.key` live under `data/`.